Belonging to the right Claude Console organization may mean you have nothing to request. When your organization has been granted access to self-hosted Claude Managed Agents, signing in at https://platform.claude.com and switching to that organization is the step to take. Everyone else needs to ask for access, and the people to contact are your Anthropic account team.